The QuickDesign skill (anthropics/claude-plugins-community) cites a production example to support its banana gate, the approval pause between a Nano Banana image edit and a Seedance video render. A mom-selfie hook segment was edited in third-person framing, with the mom holding a phone and the viewer watching her from outside. The user had wanted a true selfie point of view, with the camera as the phone and the mom looking directly at the viewer. The edit was auto-chained to Seedance with no approval gate, which burned about 360 credits on the wrong framing.